One turn of a Claude Managed Agents (beta) session has one opening event, while the preview cycle repeats per model request. Assuming the turn completes normally and the connection previews `agent.message`, a request is bracketed by `span.model_request_start` and `span.model_request_end`. Inside the bracket come `event_start`, then an `event_delta` per fragment of text, then the buffered `agent.message`. The opening event that precedes the first cycle and does not repeat within the turn is `session.status_running`.